Inside the codebase of a craft-pattern shop sits a helper that strips backticks and introductory sentences from replies before parsing them. The developer wrote it defensively for a job that has the Claude API check groups of customer questions, and she would like a simpler path from reply to dictionary.

Anthropic's batch content moderation example addresses the format in the prompt itself. Two instructions do this: "Respond with ONLY a JSON object" appears just ahead of the required format, and "Do not include markdown formatting or code fences in your response" closes the notes. The Python example then hands the text in the `response` from `claude-haiku-4-5-20251001` straight to `json.loads`, with no cleanup step between:

```python
text_block = next(block for block in response.content if block.type == "text")
assessment = json.loads(text_block.text)
```

She can add both sentences to her own prompt in the same places.